`anthropic::types::beta::vaults`, `anthropic::types::beta::agents` and `anthropic::types::beta::environments` are modules of the Anthropic Rust SDK that hold types for Claude Managed Agents (beta). Each module matches one resource. The `vaults` module serves `client.beta().vaults()`, the `agents` module contains agent types such as `AgentCreateParams`, and the `environments` module contains environment types such as `EnvironmentCreateParams`.

```rust
use anthropic::types::beta::agents::AgentCreateParams;
use anthropic::types::beta::environments::EnvironmentCreateParams;
```